**Which workspace ID for EFS test calls? And can I switch back to the old one afterward?**

Use the ID of the new workspace where you turned on Enterprise Frontier Safeguards (EFS), and keep using it wherever you want EFS coverage. On Claude Models on Google Cloud (Anthropic managed), that ID belongs in the test requests you send while checking the setup and in every later request that EFS should cover. EFS, which is in beta, is a workspace setting: it applies to every request to every model in a workspace where it's on. The Default Workspace can't use EFS. When you move real traffic over after the check, update those requests to carry the new workspace's ID.